**Anthropic measured these savings itself, so I can promise them to my client, yes?** *I'm writing a proposal for a Claude API cost cleanup.*

Don't promise them. Figures from Anthropic's published cost-optimization runs tell you which way an effect points and roughly how large it is. They are directional and carry no guarantee for another workload. A number becomes true for your client's project only after it has been validated there, by applying the change and measuring the result. In the `/claude-api cost-optimize` workflow, that is the job of the Step 3 validation loop. In the proposal, present published results as the expected direction, and commit to specific savings once you have measured them on the client's own traffic.